The Endform plugin is listed in the Claude marketplace at claude.com/marketplace/plugins/endform. It connects an agent to Endform, a service that runs an existing Playwright suite in parallel. According to the listing, the plugin lets the agent run a team's tests on Endform and find three kinds of problem tests: failing ones, flaky ones (tests whose results are inconsistent from run to run), and slow ones.